The product manager of a meeting-notes service asks for an upgrade to Claude Opus 5.6 and writes "cost: unchanged" on the ticket. The service currently uses Claude Sonnet 5.6 through the Messages API, and the manager reasons that the matching version numbers mean matching rates.

The developer should correct the ticket. Claude Opus 5.6 has higher input prices and higher output prices than Claude Sonnet 5.6. The same is true against Claude Sonnet 5.5 and Claude Sonnet 5, so starting from an older Sonnet 5 model doesn't change the direction. For this service both sides of the bill are affected: the long transcripts it sends in are input, and the summaries it gets back are output. Before replacing `claude-sonnet-5-6` with `claude-opus-5-6`, the team should recompute its estimate for both token types at the Opus 5.6 rates.